**Worked Example: A Team That Both Sells and Buys**

Suppose an in-house legal team supports a company that sells its own service and also buys from vendors. The team adopts the Commercial Counsel plugin from Anthropic's claude-for-legal repository and begins setup.

Early in setup, the plugin asks which playbook to build. When the company sells, it is the vendor and the contract is usually on its own paper, so the sales-side playbook applies. When it buys, it is the customer and the contract is usually on the vendor's paper, so the purchasing-side playbook applies. The distinction flips nearly every position, including liability caps, indemnity direction, termination rights and IP ownership. The team answers that it needs both.

Setup builds the sales-side playbook first. To add the other one, the team runs:

```
/commercial-legal:cold-start-interview --side purchasing
```

Both playbooks now sit in parallel in the configuration. Before a review skill reads the playbook, it checks which side applies.

Three documents then arrive, each suited to a different review skill. A vendor agreement calls for vendor-agreement-review, a full playbook-vs-contract deviation analysis with redlines. A software subscription calls for saas-msa-review, the overlay for auto-renewal, price escalation, data exit and SLAs. An NDA calls for nda-review, whose fast GREEN/YELLOW/RED triage lets legal read only the NDAs that need it. For colleagues outside legal, stakeholder-summary translates a review into two business paragraphs.

None of these results is a legal conclusion. According to the plugin's README, every output is a cited, flagged and gated draft for attorney review. The plugin reads, applies the playbook, finds issues and drafts the memo, and the team's lawyer reviews, verifies and decides.